Priya, a research engineer at a robotics lab, read the multi-agent results in the Claude Opus 4.8 system card and wanted to know how several Claude agents were arranged to work together. Her own attempts had been a single script calling the model one request after another.

The Claude Cookbook recipe "Async multi-agent orchestration", published June 8, 2026, shows the shape of the two patterns behind those results, in Python with asyncio. The first is a fixed N-agent team: a set number of agents exists from the start, and the agents message each other as peers through a shared hub. The second is async subagents, which are spawned dynamically. Priya can run both on the public Anthropic Python SDK, look at the fixed team when her roles are known in advance, and look at spawned subagents when helpers should be created along the way.